`messages` is only one of the parts of a Claude API request that count toward the context window, the text that the model can reference while responding. Every entry in `messages` counts, including tool results, images, and documents. The system prompt and the tool definitions count alongside it. So does the output that Claude generates for the turn, and any extended thinking in that output is included. No part of the request is exempt.